**What exactly counts as my app's "domain" in Linked billing, and how far does proving it reach?**

For Linked billing apps (Claude Platform OAuth, beta), a domain is a hostname with any leading `www.` removed. The app's domain comes from its homepage, so `https://www.example.com` gives the app the domain `example.com`.

Proving a domain means adding a DNS TXT record from the Claude Console to show that you control it. Once proven, the domain covers itself and its subdomains, so proving `example.com` also covers `app.example.com` and `auth.example.com`. It stays proven afterward. An organization that Anthropic invoices for its API usage doesn't prove a domain at all.